**Could someone show me in Python how to print a Claude tool call's arguments live, then grab the finished input?**

Use fine-grained tool streaming, which sends tool input unbuffered. In the Python SDK, add `"eager_input_streaming": True` to the tool definition:

```python
import anthropic

client = anthropic.Anthropic()

with client.messages.stream(
    max_tokens=65536,
    model="claude-opus-5-6",
    tools=[{
        "name": "make_file",
        "description": "Write text to a file",
        "eager_input_streaming": True,
        "input_schema": {
            "type": "object",
            "properties": {
                "filename": {"type": "string"},
                "lines_of_text": {"type": "array"},
            },
            "required": ["filename", "lines_of_text"],
        },
    }],
    messages=[{"role": "user", "content": "Can you write a long poem and make a file called poem.txt?"}],
) as stream:
    for event in stream:
        if event.type == "input_json":
            print(event.partial_json, end="", flush=True)
    final_message = stream.get_final_message()

for block in final_message.content:
    if block.type == "tool_use":
        print(block.input)
```

Each `input_json` event carries one fragment in `partial_json`. After the loop, `stream.get_final_message()` returns the message, and its `tool_use` blocks hold the complete input in `block.input`.